Step 2 of Anthropic's `k12-lesson-differentiation` skill is named "Ground in standards", and the skill's math reference says it must still be run after a lesson has been fetched from a URL. Fetching the linked lesson completes Step 1 only; it does not stand in for standards grounding. The reference describes skipping Step 2 after a URL fetch as "the same critical failure as skipping it for an uploaded lesson," so Claude is told to continue to Step 2 in both cases.